Someone who wants to find an account, add a contact or update an opportunity by asking Claude in natural language can do so with a marketplace plugin built for the Lightfield customer relationship management (CRM) system. Notes, tasks and lists are covered as well, and each of these six kinds of data can be searched, created and updated. The plugin is listed in the Claude marketplace under the name Lightfield, and its listing presents it as a way to access and manage the CRM directly from Claude.